**I've thought of git as something for the humans on my team. Does it do anything for a Claude agent that works over many sessions?**

Yes, use git as a state-tracking tool for the agent itself. It gives Claude two things on a long task: a log of what has been done, and checkpoints that can be restored. Claude's latest models perform especially well at using git to track state across multiple sessions. When a session begins in a fresh context window, you can point Claude at that history directly, for example by telling it to review the git logs together with its progress notes and test-tracking file.